A Cowork plugin can hold any combination of four components. Skills are reusable instructions that teach Claude a workflow. Connectors are MCP servers that give Claude access to an external service. Agents are specialized subagents that Claude can delegate to. Hooks are scripts that run at defined points in a session. One plugin might contain only skills, while another includes all four.